Volunteers at a community film archive want to spread a large compiled program from one member's computer to another, without a central download. They also wonder whether every operating-system piece it links to must travel with it. The program is under the GNU General Public License v3.0, reproduced for FFmpeg 7.0.2 in THIRD_PARTY_NOTICES.md of the anthropics/skills repository.

Section 6(e) permits conveying object code, the non-source form, by peer-to-peer transmission. The volunteers must inform other peers where the object code and its Corresponding Source (all source code needed to generate, install, run and modify it) are offered to the general public at no charge under subsection 6d. Section 6 answers the second question too: a separable portion of the object code, whose source code is excluded from the Corresponding Source as a System Library, need not be included when conveying the object code work.